**Troubleshooting: a Claude NDA review Project does not match how associates review**

This entry covers a Project in Claude that has a review standards guide in Project knowledge and project instructions in the custom instructions field.

**Symptom: severity levels are wrong, or nuance is missed.**
Run 3-5 NDAs that were already reviewed through the Project and set Claude's output beside the associates' handling of the same documents. Note each missed nuance and each incorrect severity level, then refine the custom instructions. This test belongs before the Project goes live.

**Symptom: the comments do not sound like the team's.**
Check whether Claude was given any sample redlines or completed review comments during setup. They are optional, but they help Claude learn the team's commenting style and severity calibrations.

**Symptom: comments vary in shape, or escalations go unmentioned.**
Compare the custom instructions with those in the Claude Academy NDA review example, which tell Claude to do five things:

- reference the Standards Guide for every review
- apply the three-part comment structure of issue identification, risk level, and recommendation with alternative language
- use the correct severity indicators
- flag escalation triggers explicitly
- run a quality checklist before delivering

Add whichever direction is missing.

**Symptom: colleagues get different results because each built a separate setup.**
On Team and Enterprise plans, share a single Project. Everyone then reviews against identical standards without configuring an approach of their own. A change in standards requires one update to the knowledge base, and that change propagates to all users.